**Q: I assumed Legistry's Claude connector only handles ongoing bookkeeping and has nothing for setting up a company. Is that so?**

That assumption is mistaken, because formation (Gründung) is one of the areas the Legistry connector covers. Claude can prepare notary matters (Notar-Vorgänge), opening balance sheets (Eröffnungsbilanzen) and entries in the Transparenzregister, the transparency register. The tool list includes one matching name for each:

- `create_notar_vorgang`
- `create_eroeffnungsbilanz`
- `create_transparenzregistereintrag`

The listing's verb for these tasks is "vorbereiten", meaning to prepare. Using the connector does require a Legistry account with at least one company in it, and Claude asks your permission before every change.